Can a Claude app emit fewer tokens without losing quality? One customer said so, describing quality that held flat or improved while output tokens dropped. The size of the cut was about 11%. Anyone citing this result should label it accurately: it was self-reported by a practitioner and is not a benchmark measurement, and an app's own eval is the place to verify a similar gain.